**Number range, attributed evidence, open questions**

Three elements make an interview synthesis prompt for Claude Cowork work. The number range, such as five to seven themes, forces real clustering and prevents a laundry list. Attributed evidence, meaning verbatim quotes labeled with a participant ID, keeps the support for each theme in the participant's own words. Ending on open questions gives the findings doc a forward use: it tells the team what to study next.